Designers at an agency tell their team lead, Priya, that several skills and plugins shared with their group are gone, and she has started a spreadsheet from memory to work out which ones. The Compliance API activity feed in the Claude API gives her the actual list. When an RBAC (role-based access control) group's skill shares in one organization are revoked in bulk, the feed records a `group_skill_shares_revoked` activity.

```
GET /v1/compliance/activities?activity_types[]=group_skill_shares_revoked
```

The optional `skill_ids` array holds the tagged IDs of the skills whose share with the group was revoked, and the optional `plugin_ids` array does the same for plugins. `group_id` identifies the group. `revoked_count` is the combined size of both arrays, so four skills and two plugins give a count of 6, not 4.